**Case study: three rollback requests on the same morning**

A team runs a coding agent on Claude Managed Agents with a memory store (beta). Three colleagues each ask for an older text back. Every mutation to a memory writes a memory version (`memver_...`), so the answer depends on whether the wanted version is still retained. The rule is that a version is kept for 30 days after it is written and might be deleted afterward, except that the recent versions of a live memory are always kept, whatever their age.

**A style note edited badly last week.** The good version is ten days old, inside the window. The store has no restore endpoint, so the team retrieves that version and writes its `content` back with an update, `client.beta.memory_stores.memories.update()` in the Python SDK.

**A build note untouched for months.** Its versions are far older than 30 days. Because the memory is live and changes rarely, the text from before the last edit might still be in the history. The team checks the version history before promising anything.

**A deployment note deleted yesterday.** Someone ran `client.beta.memory_stores.memories.delete(mem.id, memory_store_id=store.id)`. That call did not delete the note's versions, so its text remains in history. Scrubbing content out of history takes a redact of the version. With the memory gone, the team writes the content back using `client.beta.memory_stores.memories.create()`. They do it promptly, since this works only while the version is retained, and the exception for old versions covers live memories.

Afterward the team schedules an export of versions through the API, which is the way to preserve memory history for longer than the retention period.